**Reasons `sts:AssumeRole` fails on a transcripts or review role**

An attempt to assume the transcripts or review role of an Enterprise Frontier Safeguards (EFS) Amazon S3 bucket is not allowed unless it comes from Anthropic's AWS account and passes every condition in the Terraform setup file's trust policy. A wrong `aws:PrincipalOrgID`, a wrong `sts:ExternalId`, an unlisted `sts:SourceIdentity`, an ARN outside the role's caller pattern or an ARN matching the pathed-roles pattern each prevents it. Requesting the removal source identity adds one more barrier: principals not named as removal callers are denied by `OnlyNamedRolesMayRemove`.